`anthropic_beta_rbac_role_permissions` is a data source in the Anthropic Terraform provider, which is in public beta and installs from the source address `anthropics/anthropic`. It lists the permissions held by one RBAC (role-based access control) role. The data source has a single required argument, `rbac_role_id`, a String holding the ID of the RBAC Role to read.

```hcl
data "anthropic_beta_rbac_role_permissions" "example" {
  rbac_role_id = var.rbac_role_id
}
```